The SDK's user profile argument is the input that sets the `anthropic-user-profile-id` header. Claude Platform on AWS and Claude Models on Google Cloud (Anthropic managed) both look for the user profile ID, the value attributing a request to an end customer, in that header. A request then carries a line such as:

```
anthropic-user-profile-id: uprof_011CZkZCu8hGbp5mYRQgUmz9
```

Amazon Bedrock differs, because it doesn't read this header and takes the ID in the request body.